# Analyst's field card: `org_security_control_attestation_updated`

Keep this card beside the console of your security information and event management (SIEM) system. Events of this type are Security posture activities, read on a schedule from the Claude Compliance API Activity Feed. The reading integration holds a Compliance Access Key that covers the organization and carries the `read:compliance_activities` or `read:org_audit` scope. Each event corresponds to one element of the response's `data` array.

**Two terms**

- A *security control* is one recommended setting or practice.
- An *attestation* is a person's recorded statement about a control.

**The fields**

| Field | What it tells you |
|---|---|
| `id` | The activity's identifier, such as `activity_01Hq7ZtYc4Vb2NmKx8RsPd3W` |
| `type` | `org_security_control_attestation_updated` |
| `organization_id`, `organization_uuid` | Identifiers of the organization |
| `control` | Which control, for example `directory_sync_enabled` |
| `action` | What happened to the control's attestation |
| `status` | The attestation's value |
| `actor` | Who acted |
| `created_at` | A timestamp, such as `2026-10-20T15:04:00.220114Z` |

**Values to recognize**

An `action` of `attested` means that the control had no attestation and one was recorded. A `status` of `accepted_risk`, named Accepted risk, means that the control is not in place and the organization accepts the risk.

When the action is `attested` and the actor's type is `user_actor`, the actor is the person who attested, and `created_at` is the moment they did so. That actor object includes `user_id`, `email_address`, `ip_address` and `user_agent`.

**Putting it in a sentence**

Take an event with `control` `directory_sync_enabled`, `action` `attested`, `status` `accepted_risk` and the actor `priya@example.com`. Your ticket would read: "Priya recorded an attestation for `directory_sync_enabled`, which had none; the control is not in place and the risk is accepted."